Filtering a Compliance API Activity Feed for `anthropic_access` will not reveal which admin actions your colleagues took, which API calls your applications made or who on your side read from the Compliance API. That activity type belongs to Access Transparency on Claude Platform, which concerns access by Anthropic personnel and excludes what your own organization does. For those three kinds of internal activity, use the feed's standard event types.